The mock `weather` and `news` tools in the Claude Cookbook notebook "Extended thinking with tool use" are Python functions built to tolerate varied arguments. The `weather` function trims its input to a bare city name, because Claude Sonnet 5.5 may pass "Paris, FR". The `news` function lowercases the topic and matches loosely, so "London tech" or "technology news" still resolves to a category.

```python
# inside weather(location)
location = location.split(",")[0].strip()

# inside news(topic); news_data maps categories to headlines
topic = topic.lower()
for key, headlines in news_data.items():
    if key in topic or (key == "technology" and "tech" in topic):
        return {"headlines": headlines}
```